# Worked Example: Tenant Email Replies With Claude

A property manager wants an app on Claude Platform to draft replies to tenants' emails in the manager's own style. The plan is to give Claude examples, which are pairs of a tenant's email and the reply the manager sent.

**First selection.** The manager pulls four past exchanges, and all four are complaints about repairs. A set made only of complaints has a known risk: Claude might apologize to a tenant who wrote in to say thanks. The examples should resemble the range of messages Claude will answer, so the manager chooses again:

1. A complaint about a repair.
2. A compliment on a quick fix.
3. A question about parking.
4. A request to reschedule a visit.

**What changes and what doesn't.** The topics, tenants and details now differ from one example to the next. The format and tone of the manager's replies remain the same in all four, since those are the qualities Claude should reproduce.

**Placement.** The examples go in the middle of the prompt, after the instructions and ahead of the email to be answered:

```text
(instructions describing the manager's style)

(the four examples)

Write the reply to this email:

{email}
```

The app replaces the `{email}` placeholder with each incoming message.

**Testing at scale.** The manager reads a few drafts by hand, which is a reasonable beginning. Tenants send far more kinds of email than those checks cover, so the next step is an eval: a test that measures Claude's replies against goals the manager sets, run over many more messages.